**Making a slow tool respond to cancellation (Anthropic TypeScript SDK)**

A tool that makes a long network request can be cancelled at two moments: before it begins, or partway through. For the first, the tool checks the signal with `throwIfAborted()`, which raises `AbortError` if the run was already cancelled. For the second, it passes the same signal on to `fetch` or another downstream call. Tools run by `anthropic.beta.messages.toolRunner()` find this signal on the second argument of `run`, the `BetaToolRunContext`, as `context?.signal`.

```ts
run: async (input, context) => {
  // cancelled before run() was called: throws AbortError
  context?.signal?.throwIfAborted();
  // cancelled mid-flight: fetch holds the signal
  const result = await fetch(url, { signal: context?.signal });
  return result.text();
},
```